A developer building a catalog importer for a furniture store asks Claude Sonnet 5.6 to return product records that match a schema. To mark an optional color field, he added the keyword `nullable`, and the Claude API now answers with a 400.

On Claude Opus 5.6 and Claude Sonnet 5.6, a schema used for structured outputs or for a strict tool may contain only keywords that are part of JSON Schema. `nullable` is not one of them, so he has to take it out.

His importer should also handle a separate failure, in which the schema is accepted and the output never matches it. With these two models that case arrives as a 200 with `stop_reason: "schema_enforcement_failed"`, so a success status alone does not prove that a record is usable. On Amazon Bedrock the same case is a 400.